**Where Human Review Is Required in Zoom Plugin Contributions**

The Zoom plugin is a partner-built Claude plugin for planning, building and debugging Zoom integrations. It lives under `partner-built/zoom-plugin` in the GitHub repository anthropics/knowledge-work-plugins, and its contributing guide, `CONTRIBUTING.md`, is titled "Contributing to Zoom Developer Platform Agent Skills". The guide allows contributors to use Claude or other AI assistants to create or improve the plugin's skills, each of which has a `SKILL.md` file as its entrypoint. It then names four areas of that AI-assisted work that require human review and gives a reason for each.

The first area is technical accuracy. In the guide's words, "AI may hallucinate APIs or features", so a person has to review the technical claims in a draft.

The second area is real-world gotchas, the common mistakes and limitations that skills are supposed to document. According to the guide, this knowledge "comes from actual development experience", and that origin is why a human reviews it.

Business logic is the third area. The reason given is that it involves Zoom-specific requirements and policies.

Security practices complete the list. The guide states that they "must be verified against official guidance".

The four reasons differ in kind. One concerns a failure that AI can produce, namely invented APIs or features. One concerns where the knowledge originates, which is development experience. The remaining two point to things outside the draft: Zoom's own requirements and policies for business logic, and official guidance for security practices.